After each lookup, a beekeeping supply assistant should stop and weigh what it found, such as a hive part being out of stock, before choosing its next call. Its developer also wants that reasoning available when the customer asks a follow-up question.

An agent built on the Claude API with thinking and tools can do both: reason between tool calls and keep its reasoning from one turn to the next. With adaptive thinking, Claude thinks after a tool result when the result calls for it. On Claude Opus 5.5 and Claude Sonnet 5.6, among others, reasoning between calls always appears in thinking blocks. Extended thinking, which is deprecated, does this only with a beta.

The code returns each assistant message whole with its tool result, keeping `thinking` and `redacted_thinking` blocks in order, or lets the tool runner send them back. Which blocks from earlier turns are kept depends on the model.